**What a missing custom tool policy means**

A custom tool that never had a permission policy set may show no policy at all when read from Terraform, and that absence is equivalent to `always_allow`. Configurations that check agent tool permissions should therefore treat an absent value as `always_allow`, not as `always_ask` or `auto`. This applies to the `anthropic_beta_agents` data source of the beta Anthropic Terraform provider, where the attribute in question is:

```
items.tools.custom.permission_policy
```